**Listing what a connection lets Claude call**

An IT administrator keeps an internal catalog of the add-ons her colleagues use with Claude. For each entry she records exactly which operations it exposes. The web team has asked for Tseha, which delivers an organization's development standards to Claude, so she needs its list.

Tseha's Claude marketplace listing names nine tools:

```
get_component
get_component_updates
get_standards
get_style
get_style_tokens
list_components
list_packages
list_projects
search_components
```

Five names begin with `get_`, three begin with `list_`, and one begins with `search_`. That pattern is in line with Tseha being read-only. The names also echo what Tseha provides: components, component updates, development standards, design tokens and package definitions. She can add to her catalog entry that Tseha is scoped per project and that users connect it and sign in.